`client.Get`, `client.Post` and the methods for other HTTP verbs let the Anthropic Go SDK make requests to undocumented endpoints. Any `RequestOptions` set on the client, such as retries, are respected for these requests.

```go
var (
	params map[string]any
	result *http.Response
)
err := client.Post(context.Background(), "/unspecified", params, &result)
if err != nil {
	// ...
}
```

Here `/unspecified` stands in for the endpoint's path.